An e-learning platform runs a repository-wide defect check on Claude Fable 5.1, and its lead engineer is putting off the move to the newer version for fear of a bigger invoice. Anthropic's internal defect-search benchmark on Claude Managed Agents found the opposite for this kind of work.

Running alone, with one session per part of a roughly 22-million-token Python corpus, Claude Fable 5.2 (measured before its release) scored higher and cost less than Claude Fable 5.1 at the same effort level. The F1 gain was 3.6 points at `low`, 3.8 at `medium`, and 6.1 at `high`. Cost per run was 32%, 37%, and 21% less, respectively. At `high`, for instance, Fable 5.2 scored 0.909 for $563 against 0.847 for $716.

A newer model can raise or lower cost per task, so the engineer should test Fable 5.2 on the platform's own code before switching.